`X-Claude-Code-Session-Id` is a header that Claude Code, Anthropic's agentic coding tool, added to its API requests in version 2.1.86. It lets a proxy aggregate requests by session without parsing the request body. A separate header, `x-client-request-id`, had arrived earlier in version 2.1.84, and its stated purpose was debugging timeouts.

```
X-Claude-Code-Session-Id
x-client-request-id
```